`scale_coordinates` is a helper in Anthropic's May 13, 2026 article "Best practices for computer and browser use with Claude" that converts the click coordinates Claude returns into native screen space. Each coordinate is multiplied by the ratio of the real screen dimension (`screen_w`, `screen_h`) to the dimension of the resized screenshot that was sent (`display_w`, `display_h`), then converted to an integer.

```python
def scale_coordinates(api_x: int, api_y: int, display_w: int, display_h: int,
                      screen_w: int, screen_h: int) -> tuple[int, int]:
    """Scale API-returned coordinates back to native screen space."""
    screen_x = int(api_x * (screen_w / display_w))
    screen_y = int(api_y * (screen_h / display_h))
    return screen_x, screen_y
```